**Random split left only two failures in train. Swap in a few more bad cases by hand?**

No, enlarge train instead. In eval hill-climbing for a Claude-powered app, train is the group of cases whose transcripts the analyzer reads in order to propose changes. It needs enough failures to reveal a pattern, somewhere from a handful to a couple dozen. Get there by drawing a bigger random train set, stratified by `tags[0]`, before the first round begins.

Hand-picking the worst cases biases train toward pathological examples, and the analyzer ends up tuning for the tail. Passing cases in train do no harm to the analysis, because the analyzer can still put its attention on the failures among them.